A marketing copy generator built in Ruby has an "advanced settings" box where customers paste key-value pairs. The developer plans to forward whatever arrives straight into the request to Claude, assuming that the app's own fixed settings will still win.

They won't. The Anthropic Ruby SDK offers `extra_query`, `extra_body` and `extra_headers` under `request_options:` for sending additional parameters, and an entry there overrides the documented parameter that has the same name. In the call below, a customer-supplied `max_tokens` would replace the 1024.

```ruby
anthropic = Anthropic::Client.new
customer_input = {max_tokens: 4000}

anthropic.messages.create(
  max_tokens: 1024,
  messages: [{role: "user", content: "Write a slogan"}],
  model: :"claude-opus-5-6",
  request_options: {extra_body: customer_input} # unsafe
)
```

For security reasons, the `extra_` options are meant for trusted input data only. The developer should fill them with values that the application itself controls and keep pasted text out of them.